Two developers ship a library's reading-recommendation chat, one deployment on the Claude API and one on Amazon Bedrock (`bedrock-runtime`). They want repeated history to stop costing full price, with as few code changes as possible.

Automatic caching, a form of Claude's prompt caching, needs a single field at the top level of the Messages API request body instead of markers on individual content blocks:

```json
{ "cache_control": { "type": "ephemeral" } }
```

The system then puts the cache breakpoint, the point up to which the prompt is stored for reuse, on the last cacheable block.

That covers the Claude API deployment and every other platform but one. On Amazon Bedrock (`bedrock-runtime`) a top-level `cache_control` field returns a 400 error. The Bedrock build has to use explicit cache breakpoints instead, which means placing `cache_control` directly on content blocks.